**Q: Our biggest donor won't go above $250K. I figure that only affects the top row of the gift pyramid Claude drew, right?**

It affects much more than that row. The top of a gift pyramid (the tiered breakdown of gifts a campaign needs) carries most of the weight, so a cap on the lead gift changes everything beneath it. In the Claude app you can see this by asking for a redraw under your constraint: "Redraw this assuming our lead gift tops out at $250K. What does that do to the rest of the pyramid, and where does the pressure move?" Claude draws the pyramid again with the cap in place, which shows you which of the lower tiers take on the load.